A climbing-gym network keeps a template script for swapping the secret on the VM that lets Claude query its route-setting MCP server. The template has blanks for two IDs, and the developer filling it in cannot tell whether either is needed.

Both depend on how the MCP tunnel, a Claude Platform feature in research preview, was installed. When the setup component of a Docker Compose deployment with programmatic access is re-run to rotate the tunnel token, two environment variables are conditional:

```bash
# export TUNNEL_ID=tnl_...
# export ANTHROPIC_WORKSPACE_ID=wrkspc_...
```

`TUNNEL_ID` is exported only if it was exported during install. `ANTHROPIC_WORKSPACE_ID` is exported if the Workload Identity Federation rule is workspace-scoped. The remaining variables, `ANTHROPIC_FEDERATION_RULE_ID`, `ANTHROPIC_ORGANIZATION_ID` and a fresh `ANTHROPIC_IDENTITY_TOKEN`, are set in every case.